Before planning a key change on an Amazon S3 bucket in Enterprise Frontier Safeguards (beta), find out how its IAM roles were deployed. Some setups have roles configured around a single key, with no supported path to a different one. That describes customer-owned storage deployed from either of Anthropic's files, the Terraform file or the CloudFormation template.